A release manager watches finished features wait in a queue because no reviewer has time to look at them. The release date depends on those approvals, and she wants a first review to arrive without the wait.

Qodo Merge is Qodo's pull request review product, powered by Claude. It acts at pull request time, the point where Anthropic's customer story on Qodo says delays often bottleneck releases, and it provides instant reviews that, according to the story, catch issues humans miss. As for scale, the story reported that Qodo Merge processed approximately 1 million pull requests per quarter across enterprise customers. It is the review stage of a lineup that also includes Qodo Aware, Qodo Gen and Qodo Command.